An on-call lead, Marcus, wants Claude's Sentry access available only in two incident channels and the platform workspace. Right now it works everywhere in Slack, and he has been asking people not to use it elsewhere.

Claude Tag lets an admin (**Owner** role or **Claude Tag Admin** permission) restrict a connector on its page:

1. In **Organization settings > Claude Tag**, under **Claude's access**, open the **Claude's connectors** tab and select Sentry.
2. Under **Assign access**, open the picker in the **Slack** row's **Access** column and clear the credential's checkbox.
3. Click **Add place**, choose a workspace or channel under **Where**, check the credential filled in under **Credential** (changeable if the connector holds several), and click **Add**. Repeat for each place.
4. Click **Save changes**.

Adding the platform workspace also covers every channel inside it, so those channels need no separate entries.